**Decision guide: is Claude Code, Level 2 the right workshop for you?**

Three questions determine whether Anthropic's Claude Code, Level 2 workshop fits a prospective attendee.

**Does your role match?** The workshop addresses technical individual contributors and technical leaders alike. Engineers and data scientists are in scope, and so are engineering managers, directors and CTOs. The fields it names are engineering, IT and infrastructure, data, AI and product.

**Do you have enough experience?** There are two routes in: finishing Claude Code, Level 1, or already using Claude Code hands-on. Anthropic also describes the intended attendee as someone who has had early wins with Claude Code and is ready to hand it whole projects. A concrete test is the list of Level 1 topics that the workshop expects you to be comfortable with:

- CLAUDE.md
- plan mode
- skills
- subagents
- hooks
- /code-review

Someone who picked these up through their own use meets the expectation without having attended Level 1.

**Can you get the tools ready beforehand?** Your laptop needs Claude Code installed and signed in with any paid Claude plan, and Anthropic asks you to use your company's plan if you have one. It needs git and Node as well. You must also have a GitHub account that can add a GitHub Action to a repo. Anthropic asks attendees to finish this setup before joining and to run a first prompt before the session begins.